Kwame is cleaning up after a finished client project. One of the MCP servers he saved in the MCP Inspector is retired, and he plans two chores: delete it from the list, then hunt down wherever its API key was kept.

A single command covers both. The MCP Inspector CLI's `servers/remove` method deletes the catalog entry together with its stored secrets:

```bash
mcp-inspector --cli --method servers/remove --server my-renamed-server
```

The catalog is the Inspector's list of named servers, and the name of the entry to drop goes in `--server`. Nothing connects during the removal, so it works even though the retired server no longer runs. A web client that is open at the time picks up the change. The method writes only the writable catalog, set by `--catalog`, `MCP_CATALOG_PATH`, or the default, and it refuses `--config`.